**Verification, deduplication and ranking stages: what to tell Claude Sonnet 5**

Verification, deduplication and ranking stages are parts of a code-review harness that run after the model has produced findings: they check them, merge repeats or order them. When a harness built on Claude Sonnet 5 includes any of these as a separate stage, the finding-stage prompt should say outright that the model's job there is coverage rather than filtering. Coverage here means surfacing a finding even if it is later discarded, instead of silently dropping what could be a real bug.